# Decision guide: Sign in with Claude, connector sign-up, or linked billing

Three related needs lead to different choices. Start from what you want to happen for your users.

| Your need | What fits |
|---|---|
| People register for and log in to your app with their Claude account | Sign in with Claude (beta) |
| People create an account with you while connecting your connector to Claude | Sign-up from a Verified connector, linked to your OAuth app |
| Customers' Claude usage is billed to their own organization | Linked billing |

**Choose Sign in with Claude for identity.** Claude acts as an OpenID Connect provider, meaning that it tells your app who is signing in. Your app receives an app-specific ID and may request the person's name and email address. Keep the beta status in mind when you plan.

**Add connector sign-up if you manage a Verified connector.** A person who has no account with your service can create one in the course of connecting the connector to Claude. The link is made from your OAuth app in the Claude Console: navigate to Settings > Connectors, link the connector, and test sign-up there.

**Look to linked billing when the question is who pays for Claude usage.** Sign in with Claude does not expose a person's Claude billing to your app, and their plan and Claude data are equally off limits. If your platform wants each customer's Claude usage charged to that customer's own organization, linked billing is the option to offer.